**`/status` and hooks that match `MultiEdit`**

`/status`, a command in Claude Code, gained a new warning in version 2.1.359, released January 5, 2027. The warning concerns hooks, and specifically their matcher, the part of a hook that names the tools it applies to. `/status` flagged a hook when its matcher named only `MultiEdit`, a tool that has been removed from Claude Code. The condition in the release notes is that `MultiEdit` is the only tool the matcher names.